**Advisor entry in a Claude Managed Agents roster**

An advisor entry, added to a Claude Managed Agents roster, lets a mid-tier working model consult a more capable model inside a turn. The July 2026 Claude Cookbook recipe "Advisor: let a working agent consult a stronger model mid-turn" shows how to read each consultation off the event stream and how to price it from the usage of the advisor thread. It also handles the redacted delivery arm, a case that application code should account for.